**Manual removal of invalid thinking: when it replaces `"drop_block"`**

Manual removal means deleting invalid thinking blocks from your history yourself after the Claude API's "bound to a different conversation" 400, on models with preserved thinking such as `claude-fable-5-2`. It takes the place of the beta setting `prefix_mismatch_behavior: "drop_block"` in these cases:

* You can't send the setting.
* You removed a secret, personal data, or injected text; `"drop_block"` would leave the thinking in your stored history.
* Thinking is `"disabled"` or `"between_tools"`; `"drop_block"` needs `"adaptive"`, which would turn thinking on and add output tokens.